The founder of a three-person landscaping business runs sales himself between site visits. He collects prospects at garden fairs and wants to get more out of those contacts, but he has no appetite for another routine to maintain. He wonders whether a lead tool for Claude was designed with someone like him in mind.

The Claude marketplace listing for Mojo — Pocket Capture names its intended user directly. It says the connector is built for "the operator who wants more leverage over their pipeline, not more process." That is the listing's own description of its audience. Pocket Capture handles field lead capture through QR codes, links and forms at events, booths and sites. With the connector, he asks about that operation in plain language, for example who to follow up with or whether anything in his setup is going to waste.